To check which government datasets Claude can currently reach through USAFacts, the place to look is https://usafacts.org/claude-connector/, a page that also explains more about the connector. Coverage is expected to grow: USAFacts says that economic data comes first and that further government datasets are being added over time. That plan applies to the USAFacts Government Data Connector, listed in the Claude marketplace.